**I assumed I could just invoke design-mcp-workflow myself, like the other Zoom plugin skills I run as slash commands. Is that right?**

No. In the partner-built Zoom plugin of anthropics/knowledge-work-plugins, this skill is marked as not user-invocable in its frontmatter, the metadata block at the top of its `SKILL.md` file. Two of the lines in that block read:

```yaml
name: design-mcp-workflow
user-invocable: false
```

The skill's instructions say when it applies instead: when a user wants Claude, or another MCP-capable client, to interact with Zoom via tool calls rather than only through deterministic API code. That condition is not limited to Claude, since any client capable of MCP counts.